**Starting Claude Code when organization settings can't be downloaded**

Whether a developer can work after a failed startup download of organization policy depends on the cache. With a cached copy that hasn't expired, the Claude Code CLI normally carries on using it, apart from some exceptions and from withheld values, which need a successful fetch first. With nothing cached or an expired copy, a saved Team or Enterprise claude.ai login is usually blocked from starting; where a session opens anyway, endpoint-managed settings on the device apply while server-managed settings may be missing. This is the default, without `forceRemoteSettingsRefresh`.